The **Inventory** tab of **Plugins & skills**, or the **Plugins** page in the other layout, is where a plugin or skill appears after you add your own in the **Organization settings** of a Claude Team or Enterprise organization. The item is private to your organization, and adding it doesn't publish it anywhere. From that list you then set its availability, which decides how members get it.